After getting a bare agent created through Terraform, a freelance developer building an assistant for a bookshop wonders what else he can set in the same file: instructions, tools, labels, outside servers.

In the Anthropic Terraform provider (public beta), the `anthropic_beta_agent` resource describes a Claude Managed Agents agent. Beyond the required `model` and `name`, it accepts ten optional arguments:

- `system`: the system prompt.
- `description`: what the agent does.
- `tools`: tool configurations available to the agent.
- `skills`: skills available to the agent.
- `mcp_servers`: MCP servers the agent connects to.
- `multiagent`: multiagent orchestration configuration.
- `metadata`: arbitrary key-value pairs.
- `execution_identity`: the execution principal for runs.
- `betas`: extra values for the `anthropic-beta` header.
- `deletion_protection`: whether Terraform refuses to destroy or replace the agent.

His instructions for the bookshop assistant belong in `system`, and his labels belong in `metadata`.